**Q: No patent database hooked up. Does the ip-legal FTO triage fill in patents from the model's memory?**

It is instructed not to. If neither Solve Intelligence nor a patent-research MCP is connected, the `fto-triage` (freedom-to-operate triage) skill in the ip-legal plugin of Anthropic's claude-for-legal repository tells Claude to say so explicitly. Its wording is: "Do not infer patents from model knowledge and present them as search results."

The output then carries a fixed statement beginning "**No patent database search was run.**" That statement says a structured search across the jurisdictions in scope is required before relying on the triage for any launch decision. The analysis still proceeds, limited to patents and applications that the user has named or that come up in the conversation.